**Matching `data_refreshed_at` values and a remaining gap**

Equal `data_refreshed_at` timestamps on a Usage and Cost Analytics API report and its total don't guarantee that the rows will add up. The field (`dataRefreshedAt` in Java and PHP, `DataRefreshedAt` in C# and Go) is copied from the first page onto all later pages of a report, so it can't reveal a change that happened mid-pagination. In a beta report by project or project tag (header `analytics-usage-cost-2026-08-24`), verify that you read every page. If you did, send the report request and the total request again.